For sales, design, data, meetings, and engineering, members of Anthropic's Claude Startups program for early-stage founders can claim offers from AI-native companies that build on Claude. Redemption works offer by offer, using a code in the Claude Console. Anthropic groups these offers under one name, the Claude Startup Stack.